**Startup check for model limits**

*I'd like my service to learn at boot what `claude-opus-5-5` can handle, instead of me copying numbers off a web page. Is there an endpoint for that?*

Use the Models API. It's the programmatic way to query the limits and capabilities of Claude Opus 5.5, so your service can ask for them when it starts rather than depend on values pasted into the code.

For a sanity check while you build this, the published limits for Claude Opus 5.5 are a 1M-token context window and 128K tokens of maximum output on the synchronous Messages API. A separate 300k output limit exists in beta on the Message Batches API with the `output-300k-2026-03-24` header.